**Adding MSCI data to Claude**

Someone who wants to reach MSCI's proprietary data and analytics from Claude can look in the Claude marketplace at claude.com/marketplace/plugins/msci. The page there is headed with the tagline "Data you can build on" and offers an "Add to Claude" link, which opens in a new tab. The product on that page is the MSCI Connector, whose access MSCI describes as entitlement-based.